**I'd treat exceeding the subtask cap as a failed tool call and reject the whole batch. Is that what the orchestration example does?**

It takes a softer route. In Anthropic's Python orchestration mode example for the Claude API, `run_workflow` keeps the first `MAX_TOTAL_SUBTASKS` items, which is the limit for a single Workflow call, and runs them normally:

```python
subtasks = all_subtasks[:MAX_TOTAL_SUBTASKS]
dropped = len(all_subtasks) - len(subtasks)
```

The function returns `joined, False`, so the result is not an error. When `dropped > 0`, a note leads the output: it gives the number of subtasks beyond `MAX_TOTAL_SUBTASKS` that were not run and says "rerun them in a follow-up Workflow call". The orchestrating model therefore receives the finished results and learns that work remains. The cap applies per call and does not track the whole session.